`retrieve` and `list` on `client.beta.environments` are the two read calls for Claude Managed Agents environments in the Ruby SDK. An environment is the object that a session points to through `environment_id:`. `retrieve` takes one environment ID, a value starting with `env_`, and fetches that single environment. `list` is called without an ID and returns the environments.

```ruby
env = client.beta.environments.retrieve(environment.id)
environments = client.beta.environments.list
```